**Getting cells, errors, changes and conflicts to Claude in VS Code**

Since November 23, 2026 (Claude Code 2.1.331), several VS Code situations have had their own entry point. An error, a warning, or a failed test in the test peek or Test Results view goes into the chat box through "Fix with Claude Code". A notebook cell, along with its outputs or error, is attached from the cell menu by "Add Cell to Chat". Right-clicking a changed file in Source Control offers "Add to Chat". A conflicted file's editor title and the Merge Changes group both show "Resolve Merge Conflicts".